The infrastructure group behind a mobile game defines its systems in Terraform, the infrastructure-as-code tool. The Claude Platform resources used by the game's support assistant are the exception: they were created by hand months ago, and the group doesn't want to rebuild them just to bring them into line.

Claude Platform resources can be managed under Terraform, and that includes importing existing resources. The group can import what was made by hand into its Terraform configuration.

One detail shapes the setup. The credentials needed are specified per kind of resource, so the group should check the requirement for every kind it plans to manage. The Terraform page on platform.claude.com covers, or links to pages that cover, installation, authentication, those credentials, how each resource behaves under Terraform, and importing.